What are the actual tool names Claude gets from Vibe.co for working with campaigns, strategies and advertisers?

Vibe.co's Claude marketplace listing names eight tools in those three areas. Four concern campaigns: `create_or_update_campaign`, `publish_campaign`, `list_campaigns` and `get_campaign_details`. Strategies have two, `list_strategies` and `get_strategy_details`. Advertisers also have two, `list_advertisers` and `get_advertiser_details`. Each of the three areas therefore has a listing tool and a details tool. Creating a campaign and publishing it are separate tools on this streaming TV connection. Vibe.co says new campaigns are saved as drafts and that publishing always asks the user to approve first.